**What are Claude Code, Agent Skills and the memory tool built on underneath?**

Two general tools: bash and a text editor tool for viewing, creating and editing files. According to Anthropic's April 2026 article "Agent Harness Design: 3 Patterns for Harnessing Claude's Intelligence," Claude Code is grounded in these tools, the same pair with which Claude 3.5 Sonnet reached 49% on SWE-bench Verified in late 2024.

The article also said that Agent Skills, programmatic tool calling and the memory tool are all built from the bash and text editor tools. It offered them as examples of Claude composing general tools into patterns that solve different problems.